**A new setup token in hand on Docker Compose**

After receiving a new setup token for a Claude Enterprise MCP tunnel, or whenever setup needs a token, go to the deployment directory on the first Docker Compose host. The command below prints `Setup token: `, where you paste the token, and hands it to setup as `API_TOKEN`:

```bash
(
  printf 'Setup token: '; read -rs API_TOKEN; echo
  export API_TOKEN
  docker compose run --rm -T -e API_TOKEN setup </dev/null
)
```

Look for `init completed successfully` at the end of the log. Where no token is required, such as with your own certificate authority (CA), `docker compose run --rm -T setup` alone is enough.